**Maintainer's note: what an internal Claude wrapper library changes for `anthropic` Python SDK 1.x**

Our wrapper exposes two helpers, one that runs tool loops and one that extracts typed records. The SDK's move from 0.x to 1.x affects both.

**Tool loop.** The wrapper's threshold setting used to feed `compaction_control` on `client.beta.messages.tool_runner()`. That client-side compaction no longer exists in 1.x, so the setting now drives the Claude API's server-side compaction. The feature is a beta, `compact-2026-01-12`, and it is configured as a `context_management` edit of type `compact_20260112` whose trigger type is `input_tokens`. The value once given as `context_token_threshold` becomes the trigger's `value`. Since the API minimum for that value is 50,000, the wrapper lifts smaller settings to the minimum and tells the caller.

```python
value = max(old_threshold, 50_000)
runner = client.beta.messages.tool_runner(
    ...,
    betas=["compact-2026-01-12"],
    context_management={"edits": [{"type": "compact_20260112", "trigger": {"type": "input_tokens", "value": value}}]},
)
```

A caller that had `compaction_control={"enabled": True, "context_token_threshold": 100_000}` ends up with a trigger value of `100_000`. Callers whose loop around the runner rebuilds `messages` on its own must append each whole `message.content`, with the compaction blocks left in.

**Typed extraction.** Every record in the wrapper is a Pydantic model. For that case, `client.beta.messages.parse(..., output_format=Order)`, with `Order` standing for the model class, is usually preferable to hand-building an `output_config` schema dict for `client.beta.messages.create()`. The extraction helper therefore calls `parse()` and passes it the class.